Filing formats, research scope and default deadline calculations all depend on where a law clinic practices. For that reason `/draft`, `/research-start`, `/memo` and `/deadlines` in Anthropic's legal-clinic plugin draw on jurisdiction details that the supervising professor gives at setup. Those details are the clinic's state, the county or district courts it appears in most often, and whichever local rules or standing orders depart from the state defaults. They are collected in Part 2 of `/legal-clinic:cold-start-interview`.